Alternative positions from a platform whose holdings a client review prep document already reads, Addepar for example, remain under Holdings, because that doesn't count as reading an alts platform. A separate alts read gets its own line: position count, the platform's own total if given, upcoming capital calls, a note that these sit outside assets under management (AUM) and drift, and a pointer to `/alts-brief`. Without such a read the line disappears; after a failed check it says "not checked — run /alts-brief if the household holds alts". This is "Alts held away" in the `/pre-meeting` template of Anthropic's Claude for Financial Advisors plugin.